**Keeping Claude Code from overwriting read-only Perforce files**

In a Perforce workspace, you may want Claude to run `p4 edit` on a read-only file before changing it, instead of overwriting it. Claude Code supports this for its Edit, Write, and NotebookEdit tools: they can decline to modify a read-only file and direct Claude to that command first. To turn the behavior on, use this setting:

```
CLAUDE_CODE_PERFORCE_MODE=1
```